A finance analyst automated her monthly reporting in Claude Code with a script that approves every tool call. Even so, she is asked to confirm when Claude reads a spreadsheet from a network path, and again when it uses a company connector.

Her script is a hook, a custom shell command that evaluates permissions at runtime, and it returns `"allow"`. That answer can skip the permission prompt for many calls, but these three kinds still prompt:

- MCP tools marked `requiresUserInteraction`
- reads from network paths
- connector tools that her organization set to `ask`, in sessions where that setting reaches Claude Code

The spreadsheet read falls under the second item. The connector prompt matches the third if her organization set that tool to `ask`. The hook isn't malfunctioning, and she should plan to answer these prompts herself. A matching ask rule would likewise still prompt despite the hook's `"allow"`.